The Admin API and the Claude Console wizard are two routes to the same Anthropic resources for AWS Workload Identity Federation (WIF): a federation issuer, a service account, and a federation rule. The values are identical whether they are sent to the Admin API or typed into the wizard. To open the wizard, go to `platform.claude.com/keys/workload-identity`, click **Connect workload**, and select the **AWS** tile; it then creates the resources step by step.